**Telling Claude which functions it can call**

Before Claude can request one of your functions through the Claude API, it needs three pieces of information: what the function is called, what it does, and what inputs it accepts. You supply these in a JSON schema under the keys `name`, `description` and `input_schema`. All such definitions travel together in the request body, in an array named `tools`. Here a Claude TypeScript SDK `client` sends one definition along with an existing `messages` array:

```typescript
const response = await client.messages.create({
  model: "claude-sonnet-5",
  max_tokens: 1024,
  messages,
  tools: [
    {
      name: "get_forecast",
      description: "Get the weather forecast for the next few days for a city.",
      input_schema: {
        type: "object",
        properties: {
          city: { type: "string", description: "The city to check" }
        },
        required: ["city"]
      }
    }
  ],
});
```